Re-running the Promptfoo evaluation from the Claude Cookbook summarization guide (August 7, 2024) requires one edit to the Python analysis. Columns are located by the pattern `[{model}] prompts.py:{prompt}_result`, and a pair whose column is absent is skipped by the check `if col in df.columns`. The recorded run of Claude 3.5 Sonnet and Claude 3 Haiku used the provider labels "3.5 Sonnet" and "3.0 Haiku", while `evaluation/promptfooconfig.yaml` names the providers "Sonnet" and "Haiku". For fresh results, the variable to update is `models`:

```python
models = ["Sonnet", "Haiku"]
```